A developer starting her first Zoom integration has a list of API calls to make and needs to know which permission string each one takes. The partner-built Zoom plugin in Anthropic's knowledge-work-plugins GitHub repository has a lookup file for this: `skills/oauth/references/granular-scopes.md`. Its tables pair Zoom API endpoints with their granular OAuth scopes, the permission names tied to individual endpoints, and it cites developers.zoom.us/docs/integrations/oauth-scopes-granular/ as its origin.

The names are easier to find once she knows their pattern, which is `product:action:resource` with an optional `:admin` or `:master` suffix:

```
cloud_recording:read:recording_settings:master
```

Here `cloud_recording` is the product, `read` is the action, `recording_settings` is the resource and `:master` is the suffix. She finds the row for each endpoint and copies a scope exactly as it is listed there.